A wind farm operator's maintenance reports were easy to find until the team moved its agent onto a self-hosted sandbox. The collection step, which assumed one fixed folder, now has nothing to collect.

That folder is `/mnt/session/outputs/`. In Claude Managed Agents (beta), it is where the agent writes the deliverables of an outcome, meaning the files produced for a rubric-graded goal sent as `user.define_outcome`. A client normally fetches those files after the session is idle, through the Files API with `scope_id=session.id`; `files.list` needs the `managed-agents-2026-04-01` header for that parameter.

Self-hosted sandboxes have no such directory, which explains the empty collection step. Any script, outcome description or rubric criterion that names `/mnt/session/outputs/` should be reviewed before a move to self-hosting, since the path it relies on isn't present there.